**Precise symbol navigation while searching code**

When you use Claude Code to locate the code for a feature, two kinds of navigation are useful: jumping to where something is defined and listing the places that refer to it. Claude can get both, in the form of precise "go to definition" and "find references" abilities. The way to provide them is to install a code intelligence plugin for the language your project is written in.